A writer for a synthesiser magazine has heard about an Estonian company with no staff that makes both software and hardware for musicians. Before pitching a story, he needs to know exactly what it puts out.

The description of the Code with Claude session "I built an entire music tech company with Claude" lists four things that the zero-employee company is shipping:

- a macOS gesture-to-MIDI app, which turns gestures into MIDI, the messages that electronic instruments use to communicate
- Eurorack modules, hardware units in a modular synthesiser format
- a remote synthesiser platform
- a collaborative music machine

For his pitch, the writer can name all four and attribute the list to the session description, keeping its word "shipping". The same description says that Claude was used across C++, Swift, Elixir, PCB design and go-to-market work.